A product designer has drawn a fully branded meeting screen for a Windows event-hosting app and wants it built right away. The developer has not yet seen the app join a Zoom meeting reliably and is unsure where to begin.

The Zoom plugin's Meeting SDK Windows runbook, from Anthropic's knowledge-work-plugins repository, recommends an order: choose the default/full UI first, then move to a custom UI after join/start is stable. The developer gets joining and starting meetings to work dependably with the default interface, and only then builds the designer's screen.

One more condition applies if the team wraps the SDK. The runbook says wrapper platforms, which it lists as Web, React Native and Electron, require extra runtime and bridge checks. A team choosing Electron should plan for those checks.